**Q: Our tutoring app's Claude API sessions pile up history over many turns. How aggressively should older material be dropped, and what could go wrong?**

Context editing is the server-side feature for this: it clears older content from a long conversation. There are two things to watch. The first is the prompt cache, which restarts at the point of the clear every time a clear happens. That argues for clearing enough content at once to make each restart worth it, since tiny removals pay the restart for little gain. The second is recall. Cleared content is no longer there for the model to read, so your eval should check whether Claude still handles questions that depend on earlier parts of the lesson. Message threads have their own latency guidance, so check it first if you combine them with context editing.